**Decision guide: which cleanup covers this key?**

Code in a `limited` cloud sandbox of Claude Managed Agents (beta, header `managed-agents-2026-04-01`) can hold Claude API keys from several owners. The owner decides when the key goes. Two terms matter here. The *session's organization* is the organization that runs the session. A *trusted organization* is one that an admin has added under **Trusted organizations for sandboxes** in the Claude Console.

| Who owns the key | Six-step migration | Separate job afterward |
| --- | --- | --- |
| Another organization that isn't trusted | Calls moved, API key removed | Not needed |
| The session's organization | Key stays | Move remaining calls, remove key |
| A trusted organization | Key stays | Move remaining calls, remove key |

**The key belongs to an untrusted organization.** The migration handles it. Its fifth step deletes API keys that other organizations own, and those are the only keys the six steps delete.

**The key is your own.** Finishing the migration doesn't touch it. Schedule a second piece of work that relocates the Claude API calls still made with that key to somewhere outside the sandbox and takes the key out as well.

**The key comes from a trusted organization.** Treat it like your own: it outlasts the migration and belongs in the same follow-up job. One exception concerns Claude Code routine tokens. A routine token from a trusted organization still counts as another organization's key, so calls that trigger that routine have to move during the migration.

To learn the owner of any key other than a routine token, call the Claude API from outside the sandbox, read the `anthropic-organization-id` response header, and compare it with the **Organization ID** in the Console's Organization settings. Never test a token sent to a `/v1/claude_code/routines/` URL, because a valid request starts a run.